Attaching every available Agent Skill to a Claude API request just in case has a cost: Skills that go unused impact performance. Let the task decide the count instead. Work that crosses formats or domains justifies more than one, as when your company's own logic feeds a generated document, a Word report gets exported to PDF, or Excel analysis becomes PowerPoint slides. List just the ones needed under `skills` in the Messages API `container` parameter.